**Can I skip the result for a tool that crashed?**

*Claude called three of my tools in one turn and one threw an exception. I figured I'd send back the two good results and drop the third.*

Send all three. In the Claude API, the `user` message that answers a tool-calling turn needs one `tool_result` block per `tool_use` block in the assistant's content, and a failed tool is no exception. For the call that crashed, use its `id` as the `tool_use_id`, set `is_error` to `true`, and put the error message in `content` if you have one:

```json
{
  "type": "tool_result",
  "tool_use_id": "toolu_01A09q90qw90lq917835lq9",
  "content": "ConnectionError: the weather service API is not available (HTTP 500)",
  "is_error": true
}
```

Place that block in the same message as the two successful results.